# Decision guide: which CLAUDE.md file should hold an instruction?

Claude Code reads persistent instructions from CLAUDE.md files at four scopes. To pick one, ask who the instruction is for and which projects it covers.

**Everyone in the organization?** Use the managed policy file, which IT or DevOps maintains for all users. It suits company coding standards, security policies and compliance requirements. Its path depends on the platform:

- macOS: `/Library/Application Support/ClaudeCode/CLAUDE.md`
- Linux and WSL: `/etc/claude-code/CLAUDE.md`
- Windows: `C:\Program Files\ClaudeCode\CLAUDE.md`

**Only you, in all your projects?** Put it in the user instructions at `~/.claude/CLAUDE.md`, or in `CLAUDE.md` inside the directory you set as `CLAUDE_CONFIG_DIR`. Code styling preferences and personal tooling shortcuts fit here, and nobody else receives them.

**The whole team, in one project?** Choose the project instructions, stored in `./CLAUDE.md` or `./.claude/CLAUDE.md`. Team members get this file through source control, so it should carry what applies to anyone working on the project, such as architecture, test commands and naming conventions, and leave out individual tastes.

**Only you, in one project?** Write it in the local instructions, `./CLAUDE.local.md`, and add that file to `.gitignore`. Your sandbox URLs and preferred test data are typical entries.

Claude Code loads these files from the broadest scope to the most specific: managed policy first, then user, project and local instructions. A project instruction therefore appears in context after a user instruction.